**Skill, Scheduled Task or Shortcut: Reusing a Claude in Chrome Prompt**

Once a prompt works well in Claude in Chrome, the extension that lets Claude operate web pages for you, there are several ways to avoid typing it again. A calendar-prep prompt, one that asks Claude to review tomorrow's meetings in Google Calendar and Gmail, serves as the example here.

**You want to start the workflow yourself.** Save it as a skill, which is a stored workflow. Ask Claude to save the successful prompt and give it a name, such as "prep-tomorrow". To trigger it later, type "/" and select it.

**You want it to run at a set time.** Create a scheduled task in Claude Desktop. The task needs three things:

1. The calendar-prep prompt itself.
2. An added line asking Claude to use Claude in Chrome.
3. The setting that makes the task require your computer.

Such a task works only while your computer is awake, with both Claude Desktop and Chrome open. For calendar prep, an evening schedule fits well: when the prompt runs every evening, each morning begins with the meeting prep already done.

**You still have the classic side panel.** In that interface you save a shortcut instead of a skill. Click the shortcut icon below a successful prompt. Shortcuts can be scheduled too.

| Situation | What to use |
|---|---|
| Run on demand | Skill, triggered with "/" |
| Run every evening | Scheduled task in Claude Desktop |
| Classic side panel | Shortcut, which can also be scheduled |